An automatic pause by risk detection on a self-hosted Claude Managed Agents server does not lift by itself. The agent remains paused until an administrator resumes it. Risk detection is the feature that reviews agent sessions for risky behavior, and the pause need not be automatic: when it flags an agent, you can also pause that agent yourself. A pause stops the agent's running sessions.